Twenty-four hours after a Message Batch is created is the point at which it will expire and end processing. A developer using the Claude API's beta Message Batches endpoint, which handles multiple Messages requests at once, can read both ends of that window from the returned batch object as RFC 3339 datetimes. The moment of creation is in `created_at`, and the deadline is in `expires_at`.